Finding studies on a medical or health question, a scientific question, or a social-science question is one of the listed uses of a Claude connector for peer-reviewed literature. That connector is Consensus, offered in the Claude marketplace. By the listing's account, its searches cover more than 400 million academic papers from Semantic Scholar, OpenAlex, and PubMed.